**Q: I'm new to RDS. How is the connection between the Claude apps gateway and its Postgres database secured in the AWS Terraform setup?**

Both ends insist on TLS. In the Claude apps gateway AWS Terraform module (`examples/gateway/aws/terraform` in anthropics/claude-code), the gateway's connection to its store, an RDS for PostgreSQL instance, uses `sslmode=verify-full`. The trust anchor for that check is the RDS CA bundle, `rds-global-bundle.pem`, which is baked into the container image at build time. On the database side, `rds.force_ssl=1` enforces TLS at the server. AWS rotates the CA bundle, so the module's README says to download it when it is absent rather than commit it.